**Q: If a file shows up in my Claude API file listing, I can assume it's downloadable, can't I?**

Don't assume that. Metadata returned by List Files (`GET /v1/files`) in the Claude API's beta Files API includes an optional boolean called `downloadable`, which says whether that particular file can be downloaded. Its default is `false`, so being listed doesn't mean a file can be fetched. Check the field for each file, and because it is optional with a `false` default, treat a missing value as `false`. This excerpt of a listed file shows a PDF that can't be downloaded:

```json
{
  "id": "file_011CNha8iCJcU1wXNR6q4V8w",
  "filename": "document.pdf",
  "mime_type": "application/pdf",
  "downloadable": false
}
```